**Scope of the keys that turn off connections to Anthropic**

Keys such as `disableEssentialTelemetry`, `disableNonessentialTelemetry`, `disableNonessentialServices`, and `disableAutoUpdates` in Claude Desktop on third-party (3P) control only the application's telemetry, update, and non-essential service connections. They don't alter how the inference provider handles conversation content at the endpoint. On Microsoft Foundry, the Claude API, Claude Platform on AWS, and Claude Models on Google Cloud (Anthropic managed), conversation content reaches Anthropic-operated infrastructure whatever values these keys hold.